**`platform_webhook_endpoint_secret_updated`**

`platform_webhook_endpoint_secret_updated` is an activity type in the Claude Compliance API feed, `GET /v1/compliance/activities`. It records that a webhook endpoint's signing secret was rotated; the previous secret was invalidated immediately. Three more types cover webhook endpoints: `platform_webhook_endpoint_created` for a new endpoint, `platform_webhook_endpoint_updated` for a configuration update, and `platform_webhook_endpoint_deleted` for a deleted endpoint.